**Q: With CMEK for Claude, will our stored files get sent to our cloud's key service to be encrypted there? I'm sketching the architecture and want the arrows right.**

No arrow should carry your data to the key service. With Anthropic's customer-managed encryption keys (CMEK), what crosses between Anthropic and your cloud is data keys, the keys Anthropic uses to encrypt stored data, which your own key wraps and unwraps.

On the Anthropic side, place the data keys and your stored data. On your cloud's side, place your key, inside your key management service (KMS), along with the audit log. Your data never goes to the KMS, your key never leaves the KMS, and Anthropic keeps no copy of your key.